Marcus, an IT administrator at a logistics firm, opens Claude's settings and finds connections to services he tried months ago and to a project tracker his team has since abandoned. He has left them alone because they seem harmless.

These leftovers are Custom Connectors, each linking Claude to a remote MCP server, meaning an internet-hosted server that exposes tools, prompts, and resources Claude can use. The recommended practice is to review connectors regularly and remove the ones no longer in use, which keeps the workspace both organized and secure. To see what is configured, Marcus opens Settings in Claude Desktop (`Ctrl+Comma`) or in the browser (`⌘⇧,` on macOS) and clicks "Connectors" in the sidebar. He goes through the list, removes the trial services and the abandoned tracker, and repeats the review regularly.